`startActiveSpan`, called on a tracer from `trace.getTracer("my-service")`, makes your OpenTelemetry span the parent of an Anthropic TypeScript SDK call. It takes a span name and an async callback that receives the span. Await the SDK call in the callback and call `span.end()` in a `finally` block. The example sends a `user.message` event to an existing `session` through the beta sessions API.

```typescript
import { trace } from "@opentelemetry/api";

const tracer = trace.getTracer("my-service");

await tracer.startActiveSpan("summarize_issues", async (span) => {
  try {
    await client.beta.sessions.events.send(session.id, {
      events: [{ type: "user.message", content: [{ type: "text", text: "Summarize the open issues" }] }],
    });
  } finally {
    span.end();
  }
});
```